An API feature can exist before the Anthropic Go SDK has struct fields for it. Data from such a feature is still reachable from Go, because response properties with no definition in the struct are kept in the response's `.JSON` metadata. They are stored in a `map[string]respjson.Field` named `ExtraFields`, and `.Raw()` on an entry returns that property's JSON. Here `my_unexpected_field` is a placeholder for the name of the undefined property.

```go
message, err := client.Messages.New(context.TODO(), anthropic.MessageNewParams{
	MaxTokens: 1024,
	Messages: []anthropic.MessageParam{
		anthropic.NewUserMessage(anthropic.NewTextBlock("What is a quaternion?")),
	},
	Model: anthropic.ModelClaudeOpus5_6,
})
if err != nil {
	panic(err.Error())
}
extra := message.JSON.ExtraFields["my_unexpected_field"].Raw()
fmt.Println(extra)
```